MCP Task cancellation is one of the rules at the session budget cap in Claude Managed Agents (beta) sessions with async tools. An MCP Task is an MCP call that can last longer than the usual MCP tool time limit. At the cap, if MCP Tasks are the only calls running on a thread, the server cancels them and ends their scripts. It then closes the open calls of those scripts, and calls that wait on you are closed too.